Whether devices are enrolled in MDM (mobile device management) or another endpoint management solution is the main question when choosing how to configure Claude Code centrally. With no MDM, or with users on unmanaged devices, the better match is configuration fetched from Anthropic's servers, known as server-managed settings (Claude for Teams and Claude for Enterprise). Where devices are enrolled, the operating system can protect the settings file against edits by the user, and that stronger guarantee comes from endpoint-managed settings.